**Q: I can't find a full argument list for Anthropic's Terraform resources in the Claude Platform docs. Where should I be looking? Also, is the list of resource types there complete?**

Go to the Terraform Registry: https://registry.terraform.io/providers/anthropics/anthropic/latest/docs. Each resource of the Anthropic Terraform provider has a reference page there with its arguments and attributes.

The Claude Platform docs are not the full catalog. The provider ships more resource types than they cover, and the Registry lists all of them, so search it before concluding that a resource doesn't exist.

When you start using these resources, keep deletion protection in mind. Some of them have it, and it's on by default. As long as it stays on, `terraform destroy` halts with an error rather than archiving, deleting or removing the resource.